Anika knows web caching well and is now writing a server that gives an assistant both a shared office handbook and each employee's own task list. On the web she would mark responses with a header saying who may keep a copy, and she is looking for the equivalent.

In the Model Context Protocol (MCP), version 2026-07-28, that role belongs to `cacheScope`. It is a required field on cacheable results such as `ReadResourceResult` (from `resources/read`) and `ListResourceTemplatesResult` (from `resources/templates/list`), and it indicates the intended scope of the cached response. It takes one of two values, `"public"` or `"private"`, analogous to HTTP `Cache-Control: public` versus `Cache-Control: private`.

Anika marks the handbook `"cacheScope": "public"`, since it has no user-specific data. The task lists get `"cacheScope": "private"`, which allows reuse only within the same authorization context.